**Doing another install of a Claude Enterprise MCP tunnel with my own server certificate. Should I create a new root CA each time?**

Not if you already have a suitable one. A tunnel has only two places for certificate authorities (CAs), and each new CA occupies one of them. When a CA that you created earlier for the "Your own server certificate" option is active on the tunnel, use its `ca.crt`. That lets you skip creating a CA and skip adding one to the tunnel with an Owner. The remaining steps still apply: issue `tls.crt` and `tls.key` directly from that CA, check the server certificate, and give it to the proxy through the `tunnel-tls` Secret.